An engineer at a logistics firm has wired her AI assistant as a fixed chart of steps. It works in demos, yet easy requests crawl and odd ones fail. She asks whether this design has limited anyone at larger scale.

It limited Genspark, the AI workspace company. Its original architecture was a directed graph of predefined workflow nodes, meaning steps and connections laid out in advance. That system took Genspark to millions of users and then hit a ceiling. "It was too rigid," said co-founder and CTO Kay Zhu. "It often broke on edge cases."

The symptoms came at both ends. Simple questions ran through too many steps, and hard questions hit walls that the workflow didn't know how to route around. Genspark later rewrote the product around an agent loop in which a model decides each next step.